**Decision guide: should a difficulty-router go into a Claude app to save cost?**

A difficulty-router uses a predictor to judge how hard a request is and decide whether it goes to the big model. These questions decide whether an eval can support the idea.

**What traffic will the eval use?** A router can be priced only on the full traffic distribution. On a hard subset the test defeats itself: every request routes to the big model, and the routing overhead is paid for nothing. If only a hard subset is available, the router's savings cannot be measured there.

**Has the predictor been tested?** Until it has, the savings exist on paper only.

**Does the rate card leave room for it?** Paper arithmetic with the rate card, done before any spending, can exclude whole configurations with zero eval runs. Apply it to the router candidate first.

**Which prices are being compared?** Lock the pricing basis up front and state it: the price sheet, cache-adjusted or not, promo or standard. The cost reported for a single run can diverge severalfold across bases, and cache-adjusted and flat figures separate fast at high cache rates.

**Which model actually answered?** Take the model id from each response and not from the config, and check that every case carries its usage fields, on an eval surface that reports them. Without those receipts, the router arm's numbers are not evidence.